The claude.ai Team plan doesn't include the Admin API, so organizations on that plan can't use it. A company that has a Claude Console organization can use the Admin API with that Console organization. The distinction matters for the Usage and Cost Analytics API (beta), because Claude Console organizations authenticate to it with Admin API credentials such as a Console Admin API key.